**A tutoring chat that needs reminders and fewer needless refusals**

Picture a very long tutoring conversation whose code prefilled assistant text for two reasons: to refresh context and keep Claude's role consistent, and to steer around unnecessary refusals. Moving it to a Claude 4.6 or later model, or to Claude Mythos Preview, removes last-turn prefill as an option. Refusal steering should no longer be needed, because Claude now judges refusals much better and a clearly written request should do. The reminders change location. Both needs end up in the same place, the `user` message.